The `state` of an Anthropic telemetry destination, which says whether it receives deliveries, is not changed by Terraform. After the API disables a destination, enabling it again is done through the Console or the API. With the Anthropic Terraform provider, this command also gives an enabled destination:

```sh
terraform apply -replace
```

It carries a risk: the old destination is deleted first, so export stops if the API refuses the new one.